An insurance brokerage clicked **Link and authorize** for a policy-comparison tool, but the tool's server crashed before handling the return from the browser. The brokerage says that no confirmation message ever arrived.

In Linked billing, the beta Claude Platform feature that bills an app's usage to a customer's Claude organization, approval alone doesn't send the linking email. The email depends on the code exchange: Anthropic sends it when the app's back end exchanges the code after the customer approves. If the back end never exchanges the code, as in this crash, no email goes out. A customer who approves again while still linked gets none either.

Even after a successful exchange, Anthropic doesn't guarantee that the email is sent or delivered. The tool should show its own confirmation that the brokerage is linked.